An account manager at an advertising agency has inherited a client's Facebook Ads account from another firm. She did not build it, and she wants to know what shape it is in before her first meeting with the client.

Taking over a Meta account is one of the stated uses of `meta-ads-audit`, a skill in the PaidSync plugin that connects Claude to a user's own ad accounts. The skill also serves a Meta or Facebook Ads audit or a health check. Its checks include account status, the pixel against reported results, attribution windows, structure, delivery and placements. Once the account is connected through the PaidSync connector, she can ask Claude for an audit. Under the plugin, Claude is instructed to change the account only after her yes.